**Leaving an object-only MCP server as it is**

A Model Context Protocol (MCP) server whose tools return JSON objects in `structuredContent` can stay untouched and keep functioning, and clients written before tool schemas were loosened still work with it. Only a move to arrays or primitives brings a new duty for results, namely sending the serialized JSON in a `TextContent` block too. This no-migration outcome for existing servers is part of SEP-2106, the proposal created on 2026-01-06 that reached Final status and aligns MCP tool schemas with JSON Schema 2020-12.